Claude Models on Google Cloud (Anthropic managed) supports data residency through the Messages API, where `inference_geo` determines where inference runs. The models covered on this platform are:

- Claude Fable 5.2, 5.1 and 5
- Claude Mythos 5.2, 5.1 and 5
- Claude Opus 5.6, 5.5, 5, 4.8, 4.7 and 4.6
- Claude Sonnet 5.6, 5.5, 5 and 4.6
- Claude Haiku 5.5